After a reorganization at a freight insurance broker, a claims-intake agent needs three fixes: its summary text is outdated, its label names a disbanded group, and multi-step delegation should be back on. The developer had planned three requests.

One call to the Python SDK for Claude Managed Agents (beta) covers all three:

```python
cleared_agent = client.beta.agents.update(
    agent.id,
    description=None,
    metadata={"team": None},
    multiagent={"type": "multiagent_20261001", "workflows": None},
)
```

`None` does a different job in each place. On `description` it clears the field. Inside `metadata` it deletes the `team` key and leaves other keys alone. Inside `multiagent`, the block that governs handing work to other agents, it resets `workflows` to its default, which turns dynamic workflows on. Fields not mentioned, such as `system` and `tools`, are preserved. Since `version` is omitted, the update applies whatever the agent's current version.